**Carrying a registration forward to later steps**

Setting up customer-owned storage for Enterprise Frontier Safeguards (EFS, beta) through the Admin API continues past the point where the Amazon S3 bucket is registered, and those subsequent steps need a value from the registration response. Store it when the response arrives instead of discarding the output. The value is the External Storage `id`, recognizable by its first characters: it begins with `estrg_`, as in `estrg_01SDCCSbTxrXDpWc1phhtcfK`.